**Q: Hi! New to this. Can I tell whether somebody opened our cost report on the Claude platform, and does the log say which numbers they saw?**

You can see that it was opened. The Claude Compliance API activity feed, which you query with `GET /v1/compliance/activities`, includes the type `platform_cost_report_viewed`, recorded when the cost report is viewed.

The activity does not describe the report's contents. Besides its `type`, it carries only the common fields: `actor`, `id`, `created_at`, `organization_id` and `organization_uuid`. Those give you the actor, the time and the organization, with no figures or date ranges from the report itself.

```
GET /v1/compliance/activities?activity_types[]=platform_cost_report_viewed
```